**Q: My lead insists on p99, but our test set is about 40 tasks. Will `/claude-api latency-optimize` refuse?**

No. The subcommand uses the metric you choose and says plainly what the data can and can't show. Here the caveat is a big one. p99 describes the slowest 1 in 100 requests, and it needs many tasks to measure reliably. A p99 taken from a few dozen tasks is only a hint, so a 40-task run can't establish that figure for your Claude workload. Tell your lead the number is indicative at best, and gather many more tasks if p99 has to be trusted. A before-and-after difference that falls inside the noise is reported as "can't tell".